**The `App` class in a vanilla JS MCP App**

`App`, imported from `@modelcontextprotocol/ext-apps`, is the object that a vanilla JS MCP App uses to communicate with Claude Desktop. An MCP App is an app displayed with a Model Context Protocol (MCP) tool call. The constructor takes a `name` and a `version`. Handlers such as `ontoolresult` are assigned to the instance next, and `await app.connect()` comes last.

```javascript
import { App } from "@modelcontextprotocol/ext-apps";

const app = new App({ name: "My App", version: "1.0.0" });

// Register handlers before connecting
app.ontoolresult = (result) => {
  // Handle tool results
};

await app.connect();
```